Each night, a batch job reads bug-bounty submissions and writes a short verdict on every one. It runs on Claude Mythos 5.1 at an organization verified through an Anthropic verification program, and its owner wants to know whether the newer model raises the bill.

Per token, Claude Mythos 5.2 costs less. It charges $8 USD per million input tokens where Claude Mythos 5.1 charges $10 USD, and $40 USD per million output tokens where Claude Mythos 5.1 charges $50 USD. A month of 200 million input tokens and 30 million output tokens comes to $3,500 on Claude Mythos 5.1 and $2,800 on Claude Mythos 5.2. That arithmetic assumes identical token counts, so the owner should still measure a fresh cost baseline after switching to `claude-mythos-5-2`, and confirm the organization's access to that model beforehand.